Support dashboards at Nadia's company show a wave of tool runs marked "status unknown." She traces it to her client, which flags any reply that does not state outright whether the run failed.

The Model Context Protocol (MCP), version 2026-07-28, leaves no unknown state here. A `CallToolResult`, returned by the server for a `tools/call` request, has an optional boolean `isError` that says whether the tool call ended in an error. When it is not set, it is assumed to be false, which means the call was successful.

```json
{
  "resultType": "complete",
  "content": [{ "type": "text", "text": "Done" }]
}
```

This result omits `isError`, so it counts as a success, exactly as if it contained `"isError": false`. Nadia should change her client to record a tool failure when `isError` is true and to treat a missing value as false.